**How to allow a domain's MCP servers in Claude Code while blocking one host**

Suppose developers may use remote MCP servers on any subdomain of `example.com` except staging.

**1. Write both lists in managed settings.**

```json
{
  "allowedMcpServers": [
    { "serverUrl": "https://*.example.com/*" }
  ],
  "deniedMcpServers": [
    { "serverUrl": "https://staging.example.com/*" }
  ]
}
```

Claude Code merges the lists first, checks the denylist second and checks the allowlist last. A server at `https://staging.example.com/api` matches both patterns and is blocked, because a denylist match is final.

**2. Check other ports.** A server at `https://staging.example.com:8443/api` is allowed under this policy. The deny entry spells out the hostname with no port, so it covers port 443 only, while the wildcard hostname in the allow entry covers any port. To block `https` servers on that host on every port, use `https://staging.example.com:*/*`.

**3. Decide whether users can extend the allowlist.** By default, `allowedMcpServers` entries from all settings scopes are combined, so a user's own entries add to yours. Setting `"allowManagedMcpServersOnly": true` in managed settings makes Claude Code disregard allowlists from outside managed settings.

**4. Know where deny entries take effect.** Claude Code blocks a server matching `deniedMcpServers` in managed settings, user settings or the `--settings` flag, so users can block additional servers for themselves.

**5. Expect re-evaluation.** The three checks run before a server loads, including a server from `managed-mcp.json`, and run again whenever someone reconnects a server or switches a disabled one back on in `/mcp`.